Omar, an event planner, left Claude Desktop compiling a vendor comparison on his laptop, changed his mind about the project, and quit the app to get rid of the job. When he opened Claude the next morning, the work carried on.

This is the behavior that Claude Desktop v19.39161.1 (2026-12-17) introduced. Tasks and scheduled runs on the user's computer that a quit, an update or a crash cut off began to continue when Claude starts again or when the person opens them, provided the interruption was within the last 24 hours. It helps when an update or crash lands in the middle of work, because the task doesn't have to be requested again. It also means that quitting is not a way to cancel. To end the vendor comparison for good, Omar presses Stop.